**Terse one from a UI developer:** "Managed Agents subagent is waiting on a custom tool result. I interrupt it. Do I wait for a closing message from Claude before updating its status?"

**Expert reply:** Don't wait, because none is coming. When `user.interrupt` hits a child thread blocked on `requires_action` in Claude Managed Agents (beta), the model is not sampled. The server itself closes each pending tool call with an error result and goes straight to re-emitting `session.thread_status_idle`, this time with `stop_reason: end_turn`. Use that event as your signal to update the display. Threads belonging to a dynamic workflow run are not covered by this behavior; they have separate interrupt rules.